An application may need to let people sign in with Claude, or to start the approval for Linked billing, and each job has a button of its own. The first calls for the sign-in button and the second for the Linked billing button. Both belong to Claude Platform OAuth, a Beta Service, and there is no separate look to learn for either one, because their design is identical.